Before Anthropic can be granted access to a project's Claude Opus 5.6 prompts and responses on Claude Models on Google Cloud (Google managed), the project goes through two setup steps ahead of the final `setPublisherModelConfig` request. Step one takes place in Model Garden, where you consent to the Advanced AI Safety Addendum. Step two has a standard path (**Enable** on the model card, then the questions and the terms) and a private-offer path (acceptance in Cloud Marketplace, then the `enableModel` API for the model's location). Together these steps begin turning on data sharing.